**Q: We're new to government sales, and I assumed the competition starts when the RFP is published. Does Pursuit see it that way too?**

No, Pursuit argues the opposite. Its plugin listing in the Claude marketplace says that by the time a government RFP (request for proposals) posts, "it's usually wired for a vendor who has been in the room for months, favoring relationships over merit." In Pursuit's view, then, a vendor with an existing relationship usually holds the advantage before the RFP is public. This is Pursuit's own claim, and the word "usually" qualifies it. The claim is the premise for the product: Pursuit says it surfaces verifiable buying intent 6-18 months before a solicitation exists.